The `fallbacks` field of server-side fallback, the Claude API beta that retries refusals on another model, accepts the string `"default"` or a list of entries. Any other string produces this 400 `invalid_request_error`:

```text
fallbacks: Input should be a valid array
```

The beta version matters too. Sending `"default"` with `server-side-fallback-2026-06-01` yields the same error, so switch to `server-side-fallback-2026-07-01` or supply a list.